**Why finished async results stay in the prompt**

An async tool call that ended long ago can still sit in the prompt, along with every result it received, even though tool result clearing is turned on. This is expected in the Claude Messages API. Async tools and context editing work together, yet async calls and their results are not removed, whether the call is running or finished. The edit that behaves this way is `clear_tool_uses_20250919`.